**I want actual numbers comparing Claude with my custom skill against Claude without it. Where do I get those?**

Run Anthropic's `skill-creator` skill in Cowork or Claude Code. Besides running your skill on the test prompts you agree on, in those two products it sends the same prompts through without the skill, which gives you a baseline. All the runs happen in parallel, and the results include pass rates, timing and token counts so you can set the two conditions side by side.

Chat won't give you this comparison, since there `skill-creator` works through prompts one at a time and shows results in the conversation. For Claude Code, note the setup step: you install `skill-creator` as a plugin.